Rather than rebuild his setup piece by piece, Jamal, a data engineer, wants to carry his existing configuration into Claude Code with one command. The command refuses and exits with code 1.

The command is `claude import`. Claude Code turns it on through a feature flag, a switch that it fetches from Anthropic and caches on disk. When the cached value is off, the import doesn't start and Claude Code prints:

```text
`claude import` is not yet available in this build. Run `claude` and use /mcp or edit ~/.claude/settings.json directly.
```

Jamal checks the usual causes. He may not have started a session since installing, in which case he starts `claude`, waits for it to load, exits, and retries. Otherwise his provider, gateway, or an environment variable such as `DISABLE_TELEMETRY` may prevent flag fetching, and he configures things manually.